**Two conditions for logging "served by fallback"**

A script that tracks how often a backup model answers in place of Claude Fable 5.2 must confirm two things about each Claude API response. First, the turn did not end in refusal, since the backup can decline too. Second, a fallback model ran, including on sticky turns where `content` shows no `fallback` block. The evidence for the second condition is a `fallback_message` entry in `usage.iterations`. For requests using the beta `fallbacks` parameter, bash and jq combine them:

```bash
if [ "$(echo "$response" | jq -r '.stop_reason')" != "refusal" ] && \
   echo "$response" | jq -e '[.usage.iterations[]? | select(.type == "fallback_message")] | length > 0' > /dev/null; then
  echo "fallback model served this turn"
fi
```